An e-commerce company tracks, by repository name, what its Slack-based Claude assistant may touch on GitHub. One row shows a name that no longer matches GitHub, and another removal arrived without any name.

The tracker should key on GitHub repository IDs. In Claude Tag's Activity Feed, a Bundle's repository change records `ccr_agent_proxy_profile_updated`, and each item in `github_access_changes` offers names (`repos_added`, `repos_removed`) and IDs (`repo_ids_added`, `repo_ids_removed`). A name may be stale, which explains the first row.

The nameless removal has two possible causes. Either the change came through the API and the organization stores its data outside the US, or the organization uses a customer-managed encryption key, might use one, or couldn't be checked for one. In both cases removed repositories are reported by ID alone, so `repo_ids_removed` is the field to read. The Claude Tag API is in beta, for Claude Enterprise organizations only.